**Q: Need a snippet to sanitize page text for an approval prompt. Both Python and TS, please.**

For the `confirm` approval callable in the browser toolset class (beta, Claude Python and TypeScript SDKs), serialize the value as JSON and escape every character outside printable ASCII. Python's `json.dumps` does it with `ensure_ascii=True`:

```python
import json

def shown(value: object) -> str:
    return json.dumps(value, ensure_ascii=True, indent=2)
```

The TypeScript version follows `JSON.stringify` with a replace that turns each such character, apart from newlines, into a `\u` escape:

```typescript
const shown = (value: unknown): string =>
  JSON.stringify(value, null, 2).replace(
    /[^\n\x20-\x7e]/g,
    (match) => `\\u${match.charCodeAt(0).toString(16).padStart(4, "0")}`
  );
```

Apply the helper to both the page's URL and the call's input before a person sees them, since either can contain text from the page.